Reviewing a pull request, a senior engineer finds a setter that makes sense for only one case of an enum, a hidden on/off field that tracks state, and a handful of small "is it this kind?" methods. She wants grounds for asking for changes.

The CLAUDE.md of anthropics/anthropic-sdk-rust, Anthropic's Rust SDK, supplies them under the principle "What cannot be right does not compile." A setter is on the struct of a variant, never on the enum. A state that callers can see is a type or an enum, never a private flag.

The small methods fall under a second rule: no helper for what Rust can already say. A variant of a union gets no `as_x()` or `is_x()`, because callers `match`. For conversions, `From`, `TryFrom` or `Into` come before a name of the SDK's own.